Splitting a document into sections and downsampling its embedded images are two things to try when a PDF is too heavy for a Claude request. Downsampling can help with large files because every page is processed as an image. The need can arise with pages to spare and even when the file is referenced through the Files API, since requests with large PDFs can fail before the page limit. Files with many small-font pages, complex tables, or heavy graphics may fill the context window early, and these are known as dense PDFs.